**Questions from a sales manager adopting Claude Cowork for weekly pipeline reviews**

*How do I get every rep to score deals the same way?*
Share a customized `/pipeline-review` skill. This skill comes from the Sales plugin for Claude Cowork, and once you have tailored it, it carries three things of yours: the stage criteria, the thresholds for calling a deal at risk, and the format of the review doc. Each rep runs it on their own pipeline, and the team meeting gets one consistent doc from each person.

*We do this every week. Can the context stay in place?*
Yes. Cowork works from a folder on your machine that holds the pipeline files. Create a Cowork project from that folder, and the stage criteria, instructions and memory remain attached to it.

*Can Cowork work with our systems directly?*
Connectors provide that link, and Cowork is more powerful when it has one. They are set up by navigating to Customize → Connectors in Cowork. Permissions and access are under the user's control.

*A rep has a call scheduled on one of the flagged deals. Is there a skill for that?*
The Sales plugin also includes `/call-prep`, which is aimed at getting ready for a sales call. It supplies context on the account, research on the people attending and a proposed agenda.